A tabletop campaign helper for game masters has a hand-written Java routine that prunes old turns before each Claude call. A teammate mentions that the platform has a pre-release capability worth evaluating before the routine grows any further, and the author needs to know how to switch it on.

The capability is context editing, a beta feature. In the Anthropic Java SDK, its beta header is the constant `AnthropicBeta.CONTEXT_MANAGEMENT_2025_06_27`, added to the params builder on a request sent through `client.beta()`:

```java
import com.anthropic.models.beta.AnthropicBeta;
import com.anthropic.models.beta.messages.BetaMessage;
import com.anthropic.models.beta.messages.MessageCreateParams;

AnthropicClient client = AnthropicOkHttpClient.fromEnv();

BetaMessage message = client.beta().messages().create(
    MessageCreateParams.builder()
        .model(Model.CLAUDE_OPUS_5_6)
        .maxTokens(1024L)
        .addBeta(AnthropicBeta.CONTEXT_MANAGEMENT_2025_06_27)
        .addUserMessage("Hello, Claude")
        .build());
```

The constant's name says "context management" while the feature is called context editing, so searching autocomplete for "editing" will miss it. The reply arrives as a `BetaMessage`.